**Q: We want to build our own security agent on Claude. What does Anthropic provide for that?**

Anthropic points builders to the Claude Developer Platform. According to its cybersecurity solutions page, teams can ship defender tools and custom security agents through three routes: the Agent SDK, MCP (Model Context Protocol) and the Claude API. Anthropic lists three protections as built in: sandboxed execution, credential isolation and audit logging. The platform is the option Anthropic presents for teams deploying their own security agents, alongside Claude Security for finding and fixing vulnerabilities and the Code Review skill for automated pull request reviews.